The migration log comes from the `$server-migrate` job, where `$server` is the server Deployment's name, in a Kubernetes rollback of self-hosted Claude Managed Agents. Read it in a separate terminal while Helm waits on the server chart:

```bash
kubectl -n cma-server logs job/$server-migrate
```

The right log shows the old release's number after `binary:`. If the new release's number appears, run the command again. A failed migration's log disappears, so repeat the server chart's `helm upgrade` if you miss it.